**How do I see every federation issuer set up in my Anthropic organization?**

*I inherited our workload identity federation setup and can't tell which issuers exist. Is there a Claude API call that shows them?*

Yes. Send `GET /v1/organizations/federation_issuers`, the List Federation Issuers endpoint, which returns the federation issuers in your organization. It is documented among the beta organization endpoints of the Claude API reference.

Two things affect your first call. The request has to carry an OAuth access token with the `org:admin` scope, since Admin API keys are not accepted there. Also, archived issuers are left out of the list unless you add `include_archived=true` to the query string, so include it when you want the full inventory of what your predecessor configured.